A cycling apparel brand that sells in one country is about to open in three more. Its international expansion manager dreads what happened at her last company, where every new country meant building a separate website from the beginning.

Webflow handles this through localization, meaning the adaptation of a site for a particular region. It localizes design, translation, and SEO (search engine optimization) in one workflow. Webflow's Claude Marketplace listing puts this under "Reach new markets" and says the result is that "regional launches go live without rebuilding each site." For the manager's three launches, the look of the pages, the translated text, and the search optimization would all be handled in that single workflow. According to the listing, none of the three would need a rebuilt site.